# A conversation about screen-control tools and thinking titles on the Claude API

**Priya:** Computer use and browser use both run client-side in the Messages API. I assumed their retention ratings matched.

**Tomas:** They match for zero data retention, meaning Legacy ZDR and the beta Enterprise Frontier Safeguards ZDR. With the `computer` toolset or tool, screenshots and files are captured and stored in your environment, not by Anthropic, and it is HIPAA eligible too. With the `browser` toolset, Anthropic doesn't run the browser actions or retain page content beyond standard API handling, but HIPAA readiness doesn't cover it.

**Priya:** So a HIPAA-enabled organization gets an error for browser use?

**Tomas:** No. Requests that include the browser use tool are not blocked. The organization itself has to keep protected health information out of that tool.

**Priya:** Is anything rejected outright?

**Tomas:** Thinking titles are. If a HIPAA-enabled organization sends the beta header `thinking-display-titles-2026-12-01`, the request returns a 400 error.

**Priya:** Does that rule out thinking in general?

**Tomas:** It affects only titles, the `display: "titles"` option, which is ZDR eligible and nothing more. The `thinking` parameter and adaptive thinking on `/v1/messages` are eligible for ZDR and HIPAA readiness alike.

**Priya:** What other platform features have that split of ZDR yes, HIPAA no?

**Tomas:** Besides browser use and thinking titles, there are the advisor tool, threshold compaction, the tool search tool, web fetch and cache diagnostics. Two carry conditions. Web fetch from `web_fetch_20260209` onward counts for ZDR only with dynamic filtering turned off, and cache diagnostics is rated "Yes (qualified)" because it briefly keeps a fingerprint of hashes and token-count estimates.